**Q: I assumed the status command in Claude for Legal's clinic plugin spits out one generic case summary for everybody. True?**

No, the status is reported by audience. In the legal-clinic plugin of Anthropic's Claude for Legal, `/legal-clinic:status` gives case status for one of three audiences: client, professor or court-ready. A student updating the client and a student briefing the supervising professor use the same command with a different audience. Dates are handled by a separate command, `/legal-clinic:deadlines`, which tracks case deadlines and gives malpractice-aware warnings. Even a court-ready status is a draft for attorney review, as all output from the Claude for Legal plugins is.